While budgeting for a car-review digest, a product manager counts one model request per reader question. Her developer points out that the agent opens about six review pages for each answer, using `web_fetch` on a self-hosted Claude Managed Agents server.

Those page reads belong in the estimate. Each fetch adds a model request, and the inference provider, which runs the web tools on a self-hosted server, bills for that request. Six fetches mean six additional billed requests on top of the agent's other model requests.

Two controls touch this work. The server setting `web_tools.max_content_tokens` limits how many tokens of each fetched page the model reads, for every agent on the server; it must be applied after it is added. Permission policies can require approval before an agent fetches at all.